# Design note: matching MCP notifications to the request that caused them

A Model Context Protocol (MCP) client on protocol version 2026-07-28 has two separate mechanisms for tying an incoming notification to something it sent earlier. A client's dispatcher should handle each one on its own terms.

**Subscription streams.** A `subscriptions/listen` request opens a stream of notifications. On every notification delivered through that stream, the server MUST set the `_meta` key `"io.modelcontextprotocol/subscriptionId"`. Its value is the JSON-RPC ID of the `subscriptions/listen` request that opened the stream, which lets the client correlate the notification with the originating subscription.

**Progress on in-flight requests.** A caller that puts `progressToken` in a request's `_meta` is asking for out-of-band `notifications/progress` messages. That opaque token is attached to any later notifications and associates them with the original request. The receiver may choose not to send them, so client logic should not wait on progress.

**Why the fields are optional.** `NotificationParams`, the params common to all notifications, has an optional `_meta` of type `NotificationMetaObject`. That type extends the base `MetaObject`, inherits all of its key naming rules, and adds the subscription ID as an optional key. The key is optional because notifications that do not travel on a subscription stream, progress notifications among them, do not carry it. A dispatcher therefore must not treat its absence as an error in general.

**Types for lookup tables.** The subscription ID is a `RequestId`, the unique identifier of a JSON-RPC request. `RequestId` and `ProgressToken` are both defined as string or number, so lookups need to accept either form. They never take the other forms that the broader `JSONValue` type allows, namely boolean, null, `JSONObject` and `JSONArray`.